YELLOW, in the nda-review skill of Anthropic's commercial-legal plugin (claude-for-legal repository), marks an NDA that needs a lawyer's eyes on specific items. It applies in two situations: one or more terms deviate from the team's playbook but aren't categorical deal-breakers, or a term appears that the playbook doesn't address. Claude is told to surface each item individually so that the approver can make the call on it.